Custom video apps and telehealth fall on one side of a comparison in the Zoom plugin's meeting-bots guide, while meeting bots and recording fall on the other. The guide, from the anthropics/knowledge-work-plugins repository, matches the first pair with core video features and Video SDK sessions, which is the Zoom Video SDK. It matches the second pair with full meeting features and joining Zoom meetings, which is the Zoom Meeting SDK.